Responsibility for lawful use falls on the administrators who switch on Claude for Microsoft 365 in a Claude Enterprise organization: they must ensure that their workforce complies with applicable legal obligations when using it. Being able to use the product does not mean that Anthropic's Business Associate Agreement (BAA) reaches all of it, because some Claude for Microsoft 365 features are still in beta and sit outside the BAA.